A veterinary clinic's booking system runs on a server with PHP 8.2, and its developer has been sketching raw HTTP calls so that Claude can write appointment follow-up notes. Before investing more time, she wonders whether a ready-made library would run on that server.

It would. The Anthropic PHP SDK provides access to the Claude API from any application on PHP 8.1.0 or higher, so version 8.2 qualifies. A server on an older release, such as 8.0, falls below the requirement. One Composer command adds the SDK together with version 7 of the Guzzle HTTP client:

```bash
composer require "anthropic-ai/sdk" "guzzlehttp/guzzle:^7"
```

The package name for the SDK itself is `anthropic-ai/sdk`. With it in place, the clinic's code can call Claude through the library instead of assembling each request by hand.